# How Claude Tag connects to GitLab

Claude Tag can work with an organization's GitLab projects through a connector, which is a credential that an admin adds in the Claude organization's settings and applies to workspaces and channels. In any channel where the GitLab connector applies, Claude can read repository contents, manage issues, review merge requests and comment on them, and check pipeline status. All of this goes through the GitLab API.

The setup differs from GitHub's. GitLab has no Claude app to install. An admin instead creates a GitLab user for Claude and adds that user's personal access token as the connector.

A service account dedicated to Claude puts all of Claude's GitLab activity under one identity that the organization controls. The admin decides which groups and projects the account reaches by granting it membership, exactly as for a human teammate. The account can be rescoped or revoked at any time, and nobody else's access changes.

When Claude makes an API request to the organization's GitLab host, Agent Proxy injects the token into that request. The injection happens at the network boundary, outside the sandbox, and it happens on every such request.

The connector has one important limit: it is API-only. The token authenticates GitLab API requests and does not authenticate git. Over HTTPS, cloning a private project fails and pushing to any project fails, even with the connector in place. A repository that has to be cloned into Claude's session workspace must be connected through GitHub instead.